Birders using a sightings-log assistant describe their home patch in the first few messages, so the developer pins those messages and sends them again right after each conversation summary. Testing shows no errors, and the developer ships it.

A clean response is weak evidence here. With on-demand compaction on the Claude API (beta `compact-2026-09-04`), summarized messages re-sent after the `compaction` block can pass without an error. Two things still go wrong. The model sees the same content twice, first as summary and then verbatim. And on a model with preserved thinking, where replayed thinking blocks are checked against the conversation before them, the thinking in those re-sent messages and after them becomes invalid.

Removing them is the client's job. The assistant drops every message it sent to the compaction request, pinned ones included, and keeps only the block plus whatever was appended afterward.